At a vineyard harvest-planning company, a helper script mints certificates from a per-department issuer that sits below the company root. An engineer plans to register the root with an MCP tunnel on Claude Platform (research preview) and let the departmental issuer sign the certificate for the tunnel proxy.

That layout breaks a rule for the server certificate, the one the proxy presents during inner TLS. It must be signed directly by a CA registered on the tunnel, with no intermediates between them. The CA that signs and the CA that is registered have to be the same.

A second condition links the pair: the server certificate needs an `AuthorityKeyIdentifier` extension, and its value must match the CA's `SubjectKeyIdentifier`. The script's template should therefore include that extension. Both rules concern teams issuing through their own PKI; the setup component's certificates comply automatically.